Port 4010 is where `./scripts/test` starts a mock API server, in a repository that has a mock script. The anthropic-sdk-typescript `CLAUDE.md` gives two cases in which no server is started: one is already running, or `TEST_API_BASE_URL` is set. Node is required for the mock server. A contributor who wants that server without the tests, serving `scripts/mock-spec.json.gz` by default or a spec path or URL passed to it, and running in the background with `--daemon`, uses `./scripts/mock`.